**Asked by an on-call engineer:** Helm has been hanging for a while as I put our previous self-hosted Claude Managed Agents release back, and the migration job printed `cannot downgrade`. I assume I fix something and retry the redeploy?

**Answer:** Retrying isn't the path. That message means the redeploy is over and you switch to restoring a database backup. On Kubernetes, where the line appears in the server's migration job log, wait until Helm fails, skip the remaining redeploy steps and begin the restore. Docker Compose operators meet the same text in `docker compose logs` after the old stack fails to start, and they stop there too. An old release that refuses the migrated database leaves it unchanged. A restore loses everything written since the backup started.